**Same Claude eval, same config, different scores each run. How much of that could be my own code?**

Some of it may well be. Four common sources add run-to-run variance unrelated to the system under test:

- Randomness is left unseeded.
- Unordered iteration reaches the model or the grader.
- Paths depend on timestamps.
- A stochastic simulator runs without a fixed seed.

A deterministic setup pins seeds and sorts anything whose order matters. For example, if the runner iterates over an unordered collection of documents to build a prompt, sort the documents first. For sampling parameters, use the ones you intend for production, so the eval reflects the configuration you plan to ship.